The `form-action` directive in a Content Security Policy needs `https://auth.claude.com` added to it if your site sets that directive and lets logged-in users add Sign in with Claude (beta). The flow begins at a `POST` form, and your server redirects the browser onward from it. That redirect must use status 302 or 303. Status 307 is the wrong choice, because it sends the form's contents on to the destination.